While debugging a test run, Hana, a QA engineer, finds a click in her trace and wants to know where the request came from. Did the model ask for it itself, or did something else ask for it along the way?

The field that answers this in the Claude beta Messages API is `caller`, of type `BetaToolUseCaller`. It appears on computer toolset tool use blocks, the records of on-screen actions such as `BetaComputerRightClickToolUseBlock` and `BetaComputerScreenshotToolUseBlock`. Its job is to say which party invoked the tool call: the model directly, or a server tool on the model's behalf.

`caller` is optional, so Hana's trace viewer cannot assume that every block includes it. She displays it next to the block's `id` and `name` when it is present and handles blocks that lack it without raising an error.